Claude Science, which runs locally, has three controls that Anthropic's adoption roadmap says Research IT will want to review during the foundation phase of a rollout. The first is an OS-level sandbox. The second is a deny-by-default network egress allowlist, under which outbound connections are blocked unless they are listed. The third is a human-approval broker that gates code execution, file access and remote compute.